The only key handy at a camera-rental shop is the owner's, which can issue refunds and delete listings. The new agent merely checks which lenses are available, and the developer is tempted to use that key to save a trip to the vendor's settings page.

Storing it as an `environment_variable` vault credential in Claude Managed Agents (beta) hides the value: the agent sees a placeholder, and the secret is substituted at egress. Its powers stay intact, though. Whatever the key permits, the agent can do, so excess permissions increase the potential damage if the agent behaves unexpectedly.

The credential's `allowed_hosts` and `injection_location` settings narrow which hosts and request parts receive the secret, not what the vendor lets it do. Have the vendor issue a key limited to the permissions the agent needs, here reading availability, and store that as `secret_value`.